**`ssh -v` as a test for a Claude Desktop SSH connection**

`ssh -v` is the command to build when you test a failing Claude Desktop SSH connection in a terminal and the error's **View details** shows no command to run. Take the values from the connection's settings: pass **SSH key (optional)** with `-i`, pass **SSH port** with `-p`, and put the **SSH host** value last.

```bash
ssh -v -i ~/.ssh/id_ed25519 -p 2222 devbox
```

Omit `-i` if the key field is empty, and omit `-p` if the port field is empty. On Windows, run the command in PowerShell.